`user.custom_tool_result` and `user.tool_confirmation` both respond to tool calls in Claude Managed Agents, but they carry different things. The first delivers the result of a custom tool call. The second delivers a decision, approve or deny, on a tool call that paused for approval. Such a pause happens under `always_ask`, and it also happens under `auto` in cases where the server reached no determination about the call.